**Some entries from List code artifacts have `versions: []` and a null `published_version_id`. Is that broken data I should filter out?**

Check `artifact_type` before you drop them. If it is `claude_docs`, the entry is a Claude Docs document, and those values are normal. The Claude Enterprise Compliance API lists Claude Docs documents through List code artifacts with these fields:

```json
{
  "artifact_type": "claude_docs",
  "versions": [],
  "published_version_id": null
}
```

Code that expects at least one version per artifact needs a separate branch for this type. With no version ID to pass, you download a document's current text by its artifact ID. Downloading Claude Docs through the Compliance API is in beta.